If Claude Code isn't tracking a long job that an MCP (Model Context Protocol) server began earlier, consider how you opened the current session. Three routes leave an existing MCP task unfollowed: starting a new session, using `--fork-session`, and resuming inside a one-shot `claude -p "<prompt>"` run. The fix is to get back into the session that owns the task, whether by attaching to it, by resuming it interactively, or by resuming it with the `--input-format stream-json` option.